**Q: Our teams write in a bunch of languages. What's the Anthropic SDK client called in each one for Claude Models on Google Cloud (Google managed)?**

Every name contains "Vertex" in some form, but the spelling and shape vary by language:

| Language | What to use |
| :-- | :-- |
| Python | `AnthropicVertex` |
| TypeScript | `AnthropicVertex` |
| C# | `AnthropicVertexClient` |
| Go | `vertex.WithGoogleAuth()` |
| Java | `VertexBackend` |
| PHP | `Anthropic\Vertex\Client` |
| Ruby | `Anthropic::VertexClient` |
| Rust | `vertex::Client` |

Only Python and TypeScript share the same identifier. Each team has to install the package that provides its entry. In Python, for instance, `pip install -U "anthropic[vertex]"` makes `from anthropic import AnthropicVertex` usable.